A support-ticket router built on the Claude API asks Claude which team should get a ticket, then pattern-matches the reply for a team name. Parsing free text to recover structured intent this way shows that the structure lives in the wrong place. The router really needs a JSON object with defined fields and a guaranteed shape. Turning the routing decision into a tool call provides it, because the tool schema enforces the shape and the regex becomes unnecessary.